The moderator of a weekly investor Q&A needs to promote a colleague, remove a disruptive guest, park another guest temporarily and let in the crowd waiting outside. Her company's front-end team embeds the call with the Zoom Meeting SDK Web Client View and wants to wire these actions to a moderator panel.

They are host controls on the `ZoomMtg` global object, listed in the Client View skill of the Zoom plugin for Claude:

```javascript
ZoomMtg.makeHost({ userId });
ZoomMtg.makeCoHost({ userId });
ZoomMtg.withdrawCoHost({ userId });
ZoomMtg.expel({ userId });
ZoomMtg.putOnHold({ userId, bHold: true });
ZoomMtg.admitAll({});
```

`makeHost` and `makeCoHost` assign those roles to a user, and `withdrawCoHost` removes a co-host. `expel` removes a participant. `putOnHold` puts a user on hold through a flag named `bHold`. `admitAll` admits everyone from the waiting room and, unlike the other five, takes an empty object rather than a `userId`.